**Long jobs left running over a holiday weekend**

Tomasz maintains a large open-source library. He leaves Claude Code working on a migration while he travels, with some sessions running in the background and one that he plans to steer while away from his desk. He worries about returning to find that nothing moved after Saturday.

His claude.ai login is the thing to handle before he leaves. Anyone who runs Claude Code sessions unattended should renew it early by running `/login`, because expiry affects both kinds of session:

* A Remote Control session can stop working until he signs in again.
* A background session in agent view stops making progress unless it can use another credential.

Activity in those sessions doesn't help, since using Claude Code doesn't extend the login. In Claude Code v2.1.318 or later, `claude auth status --text` shows when the login ends, if a date is known.